`agent` and `environment_id` are the two required inputs when the Python SDK creates a session in Claude Managed Agents (beta). A session is an agent instance within an environment, so it needs the ID of each:

```python
session = client.beta.sessions.create(
    agent=agent.id,
    environment_id=environment.id,
)
```

Agents are versioned resources. Because `agent` receives a plain ID string here, the session is created with the agent's latest version. On Amazon Bedrock, most session samples need changes.